Thirty days is the longest a campaign posting calendar runs in Anthropic's small-business plugin, unless the brief specifies otherwise. The table draws on the brief's themes, channels, cadence and hard dates such as launches, sales and holidays. A `Path` column sends each row to Canva or to text-only drafting: a Jun 2 Instagram feed post is marked `Canva (social)`, while a Jun 5 email is marked `Text-only`, as all email rows must be. Conflicts like two same-day posts for one product get flagged early. This work is Stage 1 of the canva-creator skill.